**Q: Removing an attached file from a Managed Agents session with the Ruby SDK: which ID goes first? `add` took the session ID up front, so I copied that order.**

Detaching uses a different order. For `delete`, the positional argument is the resource ID, and the session ID moves to the keyword argument `session_id:`:

```ruby
resource = client.beta.sessions.resources.add(
  session.id,
  type: "file",
  file_id: file.id
)

client.beta.sessions.resources.delete(resource.id, session_id: session.id)
```

A resource is something attached to a session, like this file. Its ID, which starts with `sesrsc_`, comes from the object that `resources.add` returns, so pass `resource.id` here and not the uploaded file's `file.id`. Both `add` and `list` lead with the session ID, which makes `delete` the call to check when you write it.